Customer-owned storage on Claude Platform, the bucket you bring under Enterprise Frontier Safeguards, currently falls outside Access Transparency's records. Access Transparency normally logs views of your data by Anthropic personnel as `anthropic_access` events, so finding none of them tells you nothing about the data in that bucket. For an Amazon S3 bucket, AWS CloudTrail in your own AWS account is a separate record of Anthropic's calls.